# Permanent choices in EFS customer-owned storage

Most workspace settings invite experiment, but a few in Enterprise Frontier Safeguards (EFS, in beta) do not. EFS customer-owned storage keeps a workspace's Sealed Safety Data in a bucket in your own cloud account. For a Google Cloud Storage bucket, two commitments and two early conversations deserve attention.

**First commitment: the bucket.** You put a bucket to use one workspace at a time, by selecting it in the Claude Console after it passes its test or by attaching it with the Admin API after activation. The first save or workspace creation with the bucket selected, or the first successful attach request, fixes two things. The storage destination, which the API calls External Storage, can't be deleted anymore, and every other Anthropic organization loses the ability to use that bucket for customer-owned storage. Confirm beforehand that your Console session, key or token belongs to the organization whose workspaces will use the bucket.

**Second commitment: the key.** A customer-managed key that you attach to the workspace stays attached for good. Choose a key other than the bucket's own key.

**Conversations that come first.** Speak with your Anthropic account team before you select or attach the bucket in these cases:

- You plan on several buckets or a large number of workspaces. Anthropic caps both counts. Past a cap, data doesn't arrive in your bucket, and the Claude Console reports no error.
- You use Claude Models on Google Cloud (Anthropic managed) and your organization has Legacy Zero Data Retention. Sealed Safety Data might land in Anthropic-managed storage at first.